**`defer_loading` on 27 browser members**

`defer_loading` defers the definition of the Claude API's browser use toolset for tool search. It defaults to `false` and is written inside a member's value in the `configs` object of `browser_toolset_20260801`. All enabled members must resolve to the same value. In the common case where `javascript_exec`, `file_upload`, `read_console` and `read_network` are left disabled, 27 members are enabled, and deferring the toolset requires the field to be set on every one of those 27.